**A chess coaching app and what comes back from the API**

The author of a chess coaching app wants Claude to reason about a board position before advising a student. He has two open questions before writing the request: how that reasoning will show up if he sets nothing about its presentation, and whether the request faces extra restrictions.

Both questions belong to thinking configuration on Claude Platform. Along with the `thinking` field itself, thinking configuration includes display defaults, which determine how thinking is displayed when the developer makes no choice. It also covers specific limits that apply to requests when thinking is used.

Before designing the app's coaching screen, he checks the display default so that the interface matches what the Claude API returns. He then compares his request with the limits that apply with thinking, since they bear on any request that uses it.